**Chats arrived, but everything else stayed behind**

Leila, a procurement specialist, imported her zip file into Claude Desktop connected to Claude for Government on a new computer. Her sessions are there, but her memory, skills, and project files aren't.

She most likely chose **Import sessions only** when Claude Desktop asked whether the file was her own export. That option is for a file that someone else made.

If Leila still has the zip file, she removes the import named **Claude Desktop export**. Removing it also deletes anything she has added to the imported sessions since. She then imports the same zip file again and clicks **Import as my own**.

If she doesn't remove the import first, the other data still arrives, but conversations or projects from the Claude for Government Web import can appear twice.